Whether a teammate mentions `@Claude` in Slack or a schedule fires, a Claude Tag session begins in the same way. When a person tags Claude, the task runs in the session tied to that thread, and the cloud sandbox where Claude runs commands is released after the work is done. Recurring work follows an identical loop and draws on the channel's connections, so nothing about its access differs from a request typed by hand. Claude Tag calls this recurring kind of task a routine, and a routine can be triggered by a schedule, by a channel watch, or by a repository event.